**The floor on a new `max_list_cost`**

`max_list_cost` is the cap, in cents, on the budget of a Claude Managed Agents (beta) session, so "500" stands for $5. When it is replaced on an existing session, the new amount may sit above or below the current cap. Its one lower bound is the list cost that the session has consumed so far, and the new cap must be strictly greater than that figure. A value exactly equal to the consumed list cost does not qualify.